Someone who has a file in a Claude chat and wants to get it to another person can either obtain a shareable link or have the file emailed to recipients, working through a WeTransfer account of their own. The Claude marketplace entry that provides this is the plugin named WeTransfer.